Aisha is reviewing a teammate's pull request for a tool that changes automation accounts' permissions. The HTTP request carries no version header, and she asks whether that is a bug.

For the Claude API's Update Service Account Workspace Member endpoint (`POST /v1/organizations/workspaces/{workspace_id}/service_accounts/{service_account_id}`), `anthropic-version` is an optional string header, so her teammate is allowed to omit it. If the team prefers to state a version, the example request in Anthropic's API reference sends this value:

```bash
-H 'anthropic-version: 2026-10-21'
```

The credential is a different matter and is required: the endpoint needs an OAuth access token with the `org:admin` scope and does not accept Admin API keys. Aisha approves the change after suggesting that the header be added to match the example.